# Design note: setting up a platform team's request channel with Claude Tag

**Context.** Our Slack channel receives requests from other teams, we read dashboards by hand each morning, and the migration is discussed in long threads. We plan to hand parts of all three to Claude through Claude Tag.

**Incoming requests.** Triage should behave the same in everyone's thread, so we will save it as a channel rule. The opening words explicitly tell Claude to remember it:

```text
remember for this channel: when someone tags you on a request, check whether it duplicates something already reported, answer it directly if the answer exists, and otherwise route it to the right owner with a one-line summary. Track recurring themes.
```

Under this rule, a tagged request is checked for duplicates, answered when an answer exists, and sent to an owner when it doesn't.

**Morning check.** Watching monitors becomes a routine, which is a scheduled job that Claude runs in the channel. The prompt fixes the time and the shape of the post:

```text
every morning at 7, check the dashboards and post one line per service
```

**On-demand prompts.** Three needs come up irregularly, so teammates will paste these when required:

- Someone joining a long discussion catches up with "what got decided in this thread, and what's still open?"
- A settled debate becomes an artifact through "turn this thread into a one-page decision doc".
- The project lead tracks progress by asking "where are we on the migration? What's blocked and on whom?"